A reader checking whether a fix helped needs to see when the incident began, when each mitigation or deploy happened, and where the threshold sits. Labelled vertical lines at onset and at every mitigation or deploy give the timing. The monitor's threshold, or else the target that the team holds the signal to, is drawn as a labelled line using the metric's own unit. The claude-tag-oncall plugin for @Claude Tag specifies both markings for its volume graph, the chart of one metric over time.